**Can Claude re-forecast automatically after actuals close?**

Our re-forecast is due monthly after close. I have a `/forecast-scenarios` skill saved. How do I trigger it without remembering?

Use a scheduled task, and make it a weekly check for the new close. Either ask Claude to set it up or open Scheduled in the sidebar. An example prompt:

```
Set up a scheduled task for every Monday at 9am: if new actuals have closed, run /forecast-scenarios against them, write the updated model and scenarios to Planning / FY-forecast, and save the assumptions memo alongside.
```

When new actuals are in, the skill rebases on them and refreshes all three scenarios. If the task uses a folder on your computer, keep the machine on and awake with the Claude desktop app open.